**Editing code, running Git, or controlling desktop apps from Claude Desktop**

Code editing and Git operations need direct access to the filesystem. Docker, IDEs, and databases installed on a user's computer need an integration that can reach them there, and so do hardware and desktop applications that are to be controlled. These needs favor an MCP server that runs locally over stdio instead of a remote connector on the developer's servers. Claude Desktop installs such a server from an MCP Bundle, or MCPB, a `.mcpb` file.